Farid runs a small print shop with no connected store system, only spreadsheets exported from his supplier's portal. In the inventory-planner skill of Anthropic's Small Business plugin, CSV input is a fully supported first-class mode, as two files or one. The sales history file has one row per sale or per item-day:

```
sku, date, units_sold
```

The stock file looks like this:

```
sku, name, on_hand, unit_cost, vendor, lead_time_days, on_order
```

Farid's headings do not have to match. The skill accepts whatever column names came out of the owner's system and maps them. It then reports the mapping back, so that Farid can catch a wrong guess before it becomes a purchase order.